A systems integrator is merging Claude events into her team's operations timeline. She has started writing a separate parser for secret rotations, sign-in changes, consents and membership changes, and the code keeps repeating itself.

Activities in the Claude Compliance API feed, `GET /v1/compliance/activities`, share a set of common fields. Types such as `tunnel_token_rotated`, `two_step_verification_method_added`, `user_consent_recorded` and `claude_user_role_updated` all have a required `actor`, which is one of several kinds, for example `APIActor`, `UserActor` or `UnauthenticatedUserActor`. They also have optional `id` and `created_at`, and optional, nullable `organization_id` and `organization_uuid`. One Python function can read these, leaving only type-specific fields to separate code:

```python
def common(activity):
    optional = ("id", "created_at", "organization_id", "organization_uuid")
    return {"actor": activity["actor"], **{k: activity.get(k) for k in optional}}
```

Of these five fields, only `actor` is guaranteed to be present.